Each run of `ant auth login` leaves its profile active, and the Anthropic Terraform provider finds the active profile for the Claude API without any variable being set. A variable earlier in the credential lookup order, `ANTHROPIC_API_KEY` for instance, still wins over the login and should be unset. An admin login therefore changes the active profile until you switch back:

```bash
ant auth login --profile admin --scope org:admin
ant profile activate default
```